**`HTTP_PROXY`, `HTTPS_PROXY`, and the programs that ignore them**

`HTTP_PROXY` and `HTTPS_PROXY` are environment variables that route traffic through a proxy in a Claude Code or Agent SDK deployment. Most tools an agent runs respect them, including curl, pip, npm, and git. Some programs may bypass the variables and connect directly instead. Node.js `fetch()` is one example: by default it ignores both. In Node 24 and later, setting `NODE_USE_ENV_PROXY=1` turns on support for them.